**The deprecated `id` field of `InviteDeleteResponse`**

The `id` field of the `InviteDeleteResponse` object in Anthropic's beta organization API is a string holding the ID of the Invite, and it is deprecated. Its deprecation notice reads: "Use `invite_id` instead; `id` always has the same value." The object, which belongs to the Invites endpoints, therefore carries the Invite's ID in two fields whose contents match.

```
invite_id: string
id: string        (deprecated)
```